Two cofounders disagree about their support assistant. One wants to paste their product guide into every prompt to Claude and ship this week. The other expects the guide to grow into a large library of manuals and wants to build something that picks out the relevant passages first.

The second option is Retrieval Augmented Generation (RAG), which splits documents into chunks and includes only the relevant chunks in each prompt. RAG shines with large document collections where precise, contextual answers are needed. It also requires more upfront engineering work than simply including entire documents in prompts.

Neither cofounder is right by default. Developers considering RAG should evaluate whether its benefits outweigh the additional complexity for their specific use case. For these two, that means weighing the size of their collection and the precision customers need against the work of building chunking and search.